Two similar tickets were open on the day a regional newspaper's developer connected Claude Enterprise to the newsroom's photo archive MCP server. She copied an identifier from the wrong ticket and noticed only after provisioning had finished. She wants to know whether the value was saved and whether it can still be changed.

With MCP tunnels in Claude Enterprise, it was saved: `setup`, the tunnel stack's setup component, stores the domain and ID values. The mistake is also fixable. A wrong domain or a wrong ID that setup stored can be corrected afterward, and the Wrong domain or ID reference gives the steps.

One network condition is worth checking before the fix. Any run of `setup` with a setup token needs outbound 443 TCP to `api.anthropic.com`. If the newspaper has a Claude IP allowlist, it applies to setup tokens, and setup fails with 403 when the egress address is missing.